**Request Setting or SDK Helper? Where Each Tool Runner Control Lives**

Developers who adopt the Claude SDK tool runner (beta), the helper that automates the cycle of calling the Messages API, running tools, and returning results, sometimes look for its controls among the API's parameters. Several of them are not there. The runner's hooks are helper features of the SDKs, so they act in client code and are not separate Claude API parameters.

**Controls supplied by the SDK.** `max_iterations` bounds the whole loop. The method `generate_tool_call_response()`, or `generateToolResponse()` depending on the SDK, exposes a tool result before Claude sees it. Code can use that moment to detect an error and either stop early or deal with it. A result can also be changed on its way back, for instance by transforming the output. The take-over, in which code answers a tool call from the loop, is an SDK helper as well, and it exists only in some SDKs.

**API values that the hooks adjust.** Some hooks change what the next request carries. When a turn is truncated, the runner lets code raise `max_tokens` and re-run that turn. When a tool result is worth caching, code can add `cache_control` to it for prompt caching before it is sent.

**Compaction.** Condensing a long conversation is an instructive case, because the runner once had its own client-side option for it. That option is gone from Python SDK 1.0.0 and from the TypeScript and Ruby releases that send API version `2026-10-21`. The runner still supports compaction. Server-side compaction is configured with the beta `compact-2026-01-12` and a `compact_20260112` edit placed in `context_management`. Compacting on demand before the next turn is the other supported route.